**Q: I'm building an MCP server that supports both protocol styles. How does it know which rules to apply to a given client?**

It looks at how the client opens. A server supporting both styles is dual-era in Model Context Protocol revision `2026-07-28`, and it chooses between two behaviors. When a request carries modern per-request `_meta`, the server handles it statelessly according to revision `2026-07-28`. When the client sends an `initialize` request, the handshake of revisions `2025-11-25` and earlier, the server applies legacy semantics as specified by the negotiated legacy protocol version. Those legacy semantics have a scope that depends on the transport: the stdio process on stdio, or the session on HTTP.